**Is claude-opus-5 dead? A colleague called it "legacy" and I'm not sure whether I have to move.**

It still works. Claude Opus 5, whose Claude API model ID is `claude-opus-5`, came out on July 24, 2026, and its lifecycle status is Active (legacy). "Legacy" here means that a newer model has taken its place in the lineup while the older one remains available. The current Opus model is Claude Opus 5.6, and Anthropic recommends that you consider migrating to it. A migration guide covers what changes when you move from Claude Opus 5 to Claude Opus 5.6, so start there when you plan the switch.